A queue worker for an email-sorting product catches failed Claude API calls and searches the exception text for words like "rate" or "overloaded" to decide how to label them. The developer wants something sturdier than matching on text.

The Anthropic PHP SDK provides it on the exception itself. `\Anthropic\Core\Exceptions\APIStatusException` exposes a `->type` property meant for programmatic error classification, with values such as `"rate_limit_error"` and `"overloaded_error"`. The string is read as `$e->type?->value`, so the worker can compare exact values.

```php
try {
    $client->messages->create(...);
} catch (\Anthropic\Core\Exceptions\APIStatusException $e) {
    $label = match ($e->type?->value) {
        'rate_limit_error' => 'throttled',
        'overloaded_error' => 'busy',
        default => 'other',
    };
}
```

The `default` branch is needed because those two strings are examples and other types exist.